**Q: A colleague mentioned that Box Agent uses Anthropic's Skills API for something involving banks. What's the story there?**

A customer testimonial published by Anthropic said the Skills API "gave us a straightforward way to build specialized document creation into Box Agent." The Skills API is the Claude Platform's way to upload and version skills, which are folders of instructions, scripts, and templates.

In the testimonial's bank example, a skill captures the firm's credit methodology and approved memo format. Box Agent applies that skill to the financial statements and deal documents already in Box and produces a source-grounded credit memo for analyst review. The testimonial concluded: "Banks get agents for complex workflows without building each one from scratch."